At an insurance office, all outbound web traffic has to pass through a corporate proxy. Rafael, the sysadmin, has just stood up the company's own sign-in point for Claude Code and wants to know whether that proxy will get in the way when developers log in.

It can. Claude Code sends its requests through the proxy set in `HTTPS_PROXY`, and that includes requests to a gateway. Rafael hosts Claude apps gateway, Anthropic's self-hosted gateway between Claude Code and the model provider. If the corporate proxy applies to it, sign-in needs one of two things:

* the proxy's hostname resolves to private addresses, or
* the gateway host is listed in `NO_PROXY`.

Rafael should check how the proxy's hostname resolves. If it doesn't resolve to private addresses, he adds the gateway host to `NO_PROXY`.